**`/system-design` in the Engineering plugin**

`/system-design` is a skill that ships with the Engineering plugin for Claude. It designs systems, services and architectures. The skill arrives already structured to fill in an RFC template (the team's outline for a design proposal) and to look up prior art across a wiki. It is a starting point and not a requirement: if an admin manages plugins and the Engineering plugin is not available yet, a plain design-doc prompt in Claude Cowork works without it.